A prompt of 60,000 input tokens loses no tool results under the default configuration of tool result clearing on the Claude API, because the default threshold is 100,000 input tokens and clearing begins only past it. To make clearing begin sooner or later, change that threshold, measuring it either in `input_tokens` or in `tool_uses`. The option to change is `trigger` on the `clear_tool_uses_20250919` strategy of context editing (beta), written for example as `{"type": "input_tokens", "value": 50000}`.